**Branching on `event.evaluated_permission` for custom tools**

`event.evaluated_permission` decides how a Python client of Claude Managed Agents (beta) handles each `agent.custom_tool_use` event. `"allow"` means run the tool and return its result. `"ask"` means send `user.tool_confirmation`, then run the tool only if approved. On deny, the server answers the call itself. `call_tool` and `approved_by_user` are your own functions, and this loop doesn't handle dropped streams or restarts.

```python
def send_result(event):
    client.beta.sessions.events.send(
        session.id,
        events=[{
            "type": "user.custom_tool_result",
            "custom_tool_use_id": event.id,
            "content": [{"type": "text", "text": call_tool(event.name, event.input)}],
        }],
    )

with client.beta.sessions.events.stream(session.id) as stream:
    for event in stream:
        match event.type:
            case "agent.custom_tool_use":
                match event.evaluated_permission:
                    case "allow":
                        send_result(event)
                    case "ask":
                        approved = approved_by_user(event.name, event.input)
                        client.beta.sessions.events.send(
                            session.id,
                            events=[{
                                "type": "user.tool_confirmation",
                                "tool_use_id": event.id,
                                "result": "allow" if approved else "deny",
                            }],
                        )
                        if approved:
                            send_result(event)
            case "session.status_idle" if event.stop_reason.type != "requires_action":
                break
```